A data security analyst at a construction firm knows where sensitive information lives in the company's established systems. Asked whether any has ended up in Claude Enterprise projects or uploaded files, he can only send a survey to team leads and hope they remember.

Sentra's integration with the Claude Compliance API answers the question by discovery. It finds sensitive data across projects, chats, prompts, and files, identifies data exposure risks, and extends data security and compliance controls to AI environments.

For Claude Enterprise, the Compliance API provides conversation content including chats, uploaded files, and projects; for Claude Platform, conversation content is not available through it. The Primary Owner has to enable the API from Organization settings > API. An Owner can then create a key limited to their own organization, and the Sentra setup guide describes the connection.